**Freeing disk space used by Claude Desktop**

Someone who is low on disk space can see how much Claude Desktop takes up and clear inactive Cowork tasks and Code sessions from Storage in Settings. Typing `/storage` in Cowork or Code leads there, as does the low disk space warning. This became available in v3.1623.0 (2026-10-20), except on third-party deployments. Those followed with v3.6556.1 (2026-10-22), where inactive chats can be deleted too, `/storage` also works in Chat, and the location is Settings > This computer > System.